**A checklist to forward to the customer's Admin or Billing contact**

Three settings in the customer's Claude Console can halt requests billed to them through Claude Platform OAuth linked billing (beta), and a person holding the Admin or Billing role needs to look at each:

- **Linked platforms:** set or raise the spend cap on your app's page; it takes the place of the default cap covering all linked platforms.
- **Spend limits:** raise the organization's monthly limit.
- **Billing page:** buy credits.

Ask for all three, because the Claude API doesn't reveal which one triggered `402 linked_organization_spend_limit_reached`.